Running `ant apply` with `--yes` and a Markdown agent file creates that agent on a self-hosted Claude Managed Agents server:

```bash
ant apply --yes quickstart-agent.md
```

The first thing the command prints is a warning that it `could not determine the organization and workspace`, together with a `404` error. The agent is created right after that. On your own server this warning is expected.